Replacing a plugin's zip at the same URL doesn't reach Claude Desktop on 3P devices by itself, while a regenerated timestamp in the catalog counts as an update even when no plugin changed. Both follow from how an unpinned plugin marketplace detects changes: it looks for a new commit, or for a difference of any byte in the hosted catalog. Administrators should therefore omit timestamps and edit the catalog with each new archive. That catalog file is `marketplace.json`.